# Worked example: letting a GitHub Actions workflow manage WIF on Claude Platform

A team keeps its infrastructure code in `my-org/my-repo` and wants a GitHub Actions workflow to manage Workload Identity Federation (WIF) issuers and workspace-scoped federation rules through the Claude Admin API. The workflow needs a federation rule with `oauth_scope: org:admin` that targets a service account whose `organization_role` is `admin`. It cannot create that rule for itself, so a team member does it in the Claude Console, one time for the organization.

**In the Console.** She opens the Workload identity page at `platform.claude.com/keys/workload-identity` and chooses **Connect workload**. Under **Advanced rule options** she sets the OAuth scope to `org:admin`. The wizard responds by creating a service account with the Admin organization role, or by asking her to choose an existing admin service account.

**The subject.** She pins the rule to the protected `main` branch with `repo:my-org/my-repo:ref:refs/heads/main`. A `subject_prefix` matches exactly unless its last character is `*`. She rejects `repo:my-org/my-repo:*`, since that pattern covers `pull_request` runs too, forks included, and would let anyone who can open a pull request mint an `org:admin` token.

**In the workflow.** The job points the SDK at the new rule:

```bash
export ANTHROPIC_FEDERATION_RULE_ID=fdrl_...
export ANTHROPIC_ORGANIZATION_ID=00000000-0000-0000-0000-000000000000
export ANTHROPIC_SERVICE_ACCOUNT_ID=svac_...
export ANTHROPIC_IDENTITY_TOKEN_FILE=/path/to/jwt
unset ANTHROPIC_API_KEY ANTHROPIC_AUTH_TOKEN
```

The `unset` line matters because either variable would outrank federation. `ANTHROPIC_IDENTITY_TOKEN` can replace the file variable. The Python SDK client is then built without arguments:

```python
import anthropic

client = anthropic.Anthropic()
service_accounts = client.organization.service_accounts.list()
```

The same settings can be given to the SDK as explicit constructor arguments.